**Which Playwright calls does Anthropic's webapp-testing skill show for seeing what the browser actually rendered?**

Three calls appear in the inspection step of the webapp-testing skill, found in the anthropics/skills GitHub repository:

```python
page.screenshot(path='/tmp/inspect.png', full_page=True)
content = page.content()
page.locator('button').all()
```

The first saves a full-page screenshot to `/tmp/inspect.png`. The second stores the page content in `content`, and the third gets all the buttons. These belong to the skill's reconnaissance-then-action pattern, in which selectors are identified from the inspection results and then used to execute actions. On dynamic apps, the skill says to call `page.wait_for_load_state('networkidle')` before inspecting.